A housing clinic professor keeps the clinic's handbook and sample motions in Box and is tired of copying their text into chats. Setup has just told him Box isn't connected, and he wants the steps.

The `cold-start-interview` skill of the `legal-clinic` plugin, from Anthropic's claude-for-legal repository, tells Claude to explain how to connect any connector that shows as not connected. Its example instructions for Box depend on the product:

- In Claude Cowork: Settings → Connectors → Add → Box → sign in.
- In Claude Code: add the Box MCP to the config, or use `/mcp`.

The plugin works without Box, in which case he pastes documents instead of pulling them. Connecting it makes document pulls automatic. After adding the connector, he can re-run only the integration check:

```
/legal-clinic:cold-start-interview --check-integrations
```